# Design note: checking Claude API access from the terminal before writing Python

Our setup routine for Go developers who are starting a Python client of the Claude API has three stages.

**Install the CLI from source.** Developers with Go 1.26.11 or later can build `ant`, the Claude command-line tool, with `go install`. The binary goes into `$(go env GOPATH)/bin`, so the second line is needed only if `PATH` lacks that directory.

```bash
go install github.com/anthropics/anthropic-cli/v2/cmd/ant@latest
export PATH="$PATH:$(go env GOPATH)/bin"
```

**Send one request.** After authenticating with `ant auth login` or an API key, run `ant messages create`, which calls the Messages API and prints the response as JSON. Inside `--message`, `role`, `content` and `user` are unquoted.

```bash
ant messages create \
  --model claude-opus-5-6 \
  --max-tokens 1000 \
  --message '{
    role: user,
    content: "What should I search for to find the latest developments in renewable energy?"
  }'
```

The printed object shows the shape that later code will handle. It has `model`, an `id` such as `msg_01N1ycuCkM5Mzd7WhTU4fwST`, `type` set to `"message"`, `role` set to `"assistant"`, and `content`. It also has `stop_reason`, `stop_sequence` and `stop_details`, which in a sample run of this command were `"end_turn"`, `null` and `null`. Token counts appear under `usage` as `input_tokens` and `output_tokens`.

**Set up Python.** The Anthropic Python SDK is installed with pip after a virtual environment is created and activated in a new directory:

```bash
mkdir claude-quickstart && cd claude-quickstart
python3 -m venv .venv && source .venv/bin/activate
pip install anthropic
```